**How to Get From Clone to First Run in Agent Battle**

These steps prepare a machine for Agent Battle, Anthropic's workshop in which a Claude Managed Agent drives a local Minecraft bot.

**Step 1. Clone the repository and export three variables in the same terminal.**

```bash
git clone https://github.com/anthropics/cwc-workshops
cd cwc-workshops/agent-battle
export ANTHROPIC_API_KEY="sk-ant-..."
export PARTICIPANT="<your-unique-name>"
export MINECRAFT_EULA=accept
```

The API key is optional if your environment has OAuth or workload-identity SDK auth. Setting `MINECRAFT_EULA=accept` means that you have read https://www.minecraft.net/eula and agree to it. Export these before launching Claude Code so that it inherits them.

You do not type the event server URL or the world seed, because `setup.sh` reads both from `.env.event`. If the host announces a new URL mid-session, run `git pull`, or override it with `export EVENT_URL=...`.

**Step 2. Run setup.**

```bash
claude --permission-mode acceptEdits
```

Type `/cwc-setup` at the prompt. The flag lets the shell steps run without a y/n prompt for each. Claude installs dependencies, starts the local Minecraft server and bot, connects the bot to the event relay, and repairs machine problems such as Java, npm, ports, PEP-668 and stale processes. Wait for `▸ ready`, which takes about 90 seconds on a cold first run and about 25 seconds afterward. Without Claude Code, `./setup.sh` runs the same script, and you troubleshoot it yourself.

**Step 3. Start a run.**

```bash
python3 my_agent.py
```

If setup created `.venv/`, run `source .venv/bin/activate` first in any new terminal. Each run lasts 5 minutes and posts to the leaderboard. You may run as often as you like, but runs do not sum and only the best one counts. The bot fixes the time cap and start position, the leaderboard enforces them, and nothing in `my_agent.py` controls either.